Someone who wants to hand Claude an entire multi-step job and get back a finished result is describing Claude Cowork. The job may draw on documents in a folder, on activity in connected services such as Slack, or on both. Cowork gathers its input from those places, works through the steps, and leaves the output saved where the person can open it.